The Claude Startups Program is a program for founders that offers three things: credits to build on Claude models, community, and resources to support growth. Anthropic mentions it at the end of its Problem Solvers page (claude.com/problem-solvers), after the profiles of leaders from Cursor, Legora, Lovable, Replit, Cognition and Genspark.